**Settings that `claude-security` doesn't apply**

`claude-security`, the shell command of the Claude Security plugin for Claude Code, doesn't load your repository's `.claude/` settings or hooks. Any deny rules defined there have no effect on the scan. When the scan runs in the plugin's sandbox, your organization's server-managed settings don't apply either. Adding `--no-sandbox`, which Windows requires, makes the scan run in auto mode with your user's access. The plugin's trust model covers this in more detail.